**Q: Where do I set the mode in Claude Code Action? I've been hunting for the option and can't find it.**

There is nothing you need to set. Claude Code Action, the GitHub action in anthropics/claude-code-action, has automatic mode detection: it looks at the workflow context and picks the execution mode itself, which removes the need for manual mode configuration. It chooses between two modes. Interactive Mode, also called tag mode, handles cases where someone mentions `@claude`, assigns an issue, or applies a label. Automation Mode, also called agent mode, runs when the workflow supplies a `prompt` input. This behavior is described in the action's experimental features documentation, which notes that experimental features are unstable, unsupported for production use, and may change or be removed at any time.